**Decision Guide: Code or Configuration for Zoom Video SDK License Problems**

This guide follows the Video SDK licensing reference in the Zoom Plugin for Claude, a partner-built plugin for Zoom integrations in Anthropic's `knowledge-work-plugins` GitHub repository. Video SDK is one of Zoom's software development kits.

*Does the request match a question the reference covers?* It handles two questions that it describes as common on forums: how a Video SDK license gets assigned to a user, and why a particular Video SDK feature does not work on a given account.

*Is the person asking to "assign license" or "enable feature"?* If so, the typical answer, in the reference's account, consists of two confirmations:

- The account/admin configuration is checked in the Zoom portal or Marketplace.
- The SDK credentials are checked to make sure they are from the correct account.

*Does the app use the UI Toolkit?* Some features of this user interface toolkit require paid add-ons, according to the reference. Recording, phone and captions are the examples it offers, and it marks the list as incomplete. A developer whose failing feature is among these has reason to find out whether the account has the add-on.

*Is a code change needed?* Often it is not. The reference closes its admin and account guidance with the remark “This is often not a code change, it’s configuration.” Its wording is qualified: the two confirmations are what the answer "typically" is, and configuration is "often" the fix, which leaves room for cases that turn out differently.